**Web Search and Research in Claude: which to use for career planning**

Web Search and Research are two Claude features that bring outside information into a career-planning conversation, and they differ in depth. Web Search lets Claude look up current information on the web and is meant for quick, specific answers that ground a plan. Research is the feature to enable when the question calls for more in-depth analysis. In the new Claude experience there is no web search toggle, and Claude searches the web when it helps.